# Report Assembly: The Last Step of the Initiating-Coverage Skill

Anthropic's `financial-services` repository on GitHub includes an equity-research vertical plugin, and one of that plugin's skills is `initiating-coverage`. Task 5 of the skill, called Report Assembly, is the final assembly task. Its job is to write the comprehensive equity research report and put it together as a DOCX file.

Task 5 builds on four work products that must already exist. Task 1 supplies a company research document of 6,000-8,000 words. Task 2 supplies a financial model with all 6 tabs. Task 3 supplies a valuation analysis that includes a price target and a recommendation. Task 4 supplies a zip file holding 25-35 charts.

The instructions treat this dependency as a hard gate. When any of the four earlier tasks is unfinished, Claude is told to stop immediately and let the user know which tasks have to be completed first. It may not create placeholder content, substitute for missing sections or assemble an incomplete report. The stated reason is that the report needs all of its inputs in order to be publication-ready.

Once the gate is passed, the deliverable has fixed dimensions:

| Measure | Specification |
|---|---|
| Format | `.docx` |
| Length | 30-50 pages, minimum 30 |
| Word count | 10,000-15,000 words, minimum 10,000 |
| Charts | 25-35 embedded images |
| Tables | 12-20 comprehensive tables |

The repository's README adds a condition that covers everything in it: its agents draft analyst work product for review by a qualified professional, and every output is staged for human sign-off.